`~/Documents` in the Claude for Government **Allowed workspace folders** list means, on Windows, the local Documents folder in the user profile. It does not mean a Documents folder redirected to OneDrive. To allow the redirected one as a Claude Desktop project folder, use a variable such as `%OneDriveCommercial%` or `%OneDrive%`. For Code sessions and other work that creates many files, consider listing a local folder that is not synced, such as `~/ClaudeWork`.